`.gh-state/pr_101.json` is the mock state file that shows how a run of `CMA_orchestrate_issue_to_pr.py` ended. That cookbook, for Claude Managed Agents in the anthropics/claude-cookbooks repository, has an agent drive an issue to a merged pull request inside a mock maintainer workflow. After a healthy run, the file shows three things: `state: merged`, `ci/test: pass`, and an `APPROVED` review. It sits in `.gh-state/`, the directory where the `gh-mock` script, which fakes the relevant `gh` subcommands, persists its state.